An administrator is preparing a Linux server with no browser, and signing in to Claude Code with a claude.ai account normally opens one. She holds an OAuth refresh token for the account.

When `CLAUDE_CODE_OAUTH_REFRESH_TOKEN` contains that token, `claude auth login` exchanges it directly and skips the browser. It requires a companion variable, `CLAUDE_CODE_OAUTH_SCOPES`, listing the scopes the token was issued with, separated by spaces:

```bash
export CLAUDE_CODE_OAUTH_REFRESH_TOKEN="your-refresh-token"
export CLAUDE_CODE_OAUTH_SCOPES="user:profile user:inference user:sessions:claude_code"
claude auth login
```

The scopes shown are an example and must match her token. A refresh token works once, since the exchange replaces it, so the same value can't sign in a second server. Both variables are ignored in project and local settings, so she exports them in the shell.